**Code review: moving a Claude eval script to the Batch API in Python**

*The change under review sends every eval case to three models in a single batch. The reviewer left three comments.*

**Comment 1: the labels collide.** The draft sets `custom_id` to `case["id"]` alone. This label is how a result is matched to its request, since the Batch API can return results in any order, and it must be unique within the batch. With three models, each case ID would appear three times. Please join the case ID to the model, which gives labels such as `r041_claude-haiku-4-5`. Each request holds a `custom_id` and a `params` object:

```python
batch = client.messages.batches.create(
    requests=[
        {
            "custom_id": f"{case['id']}_{model}",
            "params": {
                "model": model,
                "max_tokens": 1024,
                "messages": [{"role": "user", "content": case["prompt"]}],
            },
        }
        for model in MODELS
        for case in CASES
    ]
)
```

**Comment 2: the draft scores without checking that the run is complete.** Retrieve the batch and read `request_counts` first. It counts how many requests ended each way, so a run that came back short is visible before a score is computed. A batch that has not finished within 24 hours expires, and although an expired request is free, it has no answer to grade.

**Comment 3: the draft reads a message from every result and pairs answers by position.** Keep only the results whose type is `"succeeded"`, and key them by `custom_id`:

```python
batch = client.messages.batches.retrieve(batch.id)
print(batch.request_counts)

answers = {}
for result in client.messages.batches.results(batch.id):
    if result.result.type == "succeeded":
        answers[result.custom_id] = result.result.message
```

The scorer can then look up each answer with the same case-and-model label that was used to create the request.